`CLAUDE_CODE_DISABLE_BG_EXIT_HANDOFF` is a Claude Code environment variable, available from v2.1.196, that concerns background shell commands started by a background session's process. When it is `1`, those commands are stopped whenever the supervisor stops, restarts, or updates that process. When it is unset, they carry over to the session's next process. The variable does not change what happens when you background a session with `←` or `/background`: in-flight background work still carries over then.